**Since user profiles are a beta part of the Claude API, I expected an `anthropic-beta` header in the create call. Which headers do Anthropic's curl examples actually send?**

Anthropic's curl examples for Create User Profile (`POST /v1/user_profiles`) send `anthropic-version: 2026-10-21` and leave out `anthropic-beta` entirely. That holds for all three platforms shown: the direct Claude API, Claude Platform on AWS and Google Cloud (Anthropic managed). The `anthropic-beta` header is optional on this endpoint, and adding an older user-profiles value changes the response shape. Under `user-profiles-2026-09-04` and earlier beta headers, `programs` and `enforcement_status` are absent, and `trust_grants` is served in place of `programs`. Reading `policy_attestations` is one case that does call for a beta header, `platform-efs-attestation-2026-11-05`.